**Is it harmless to set a plugin's org-wide value to match the marketplace default?**

*My sync script would write `organization` settings for every Claude Enterprise plugin, mostly the same value they already inherit. That's a no-op, surely?*

It has an effect. In the Plugins API, setting the `organization` target ends the plugin's inheritance from its marketplace, even when the value equals the default. `organization_installation_preference_inherited` turns `false`, and the plugin stops following later changes to the marketplace default.

To restore inheritance, remove the organization-wide setting. In the Python SDK:

```python
client.organization.plugins.installation_settings.remove(
    "organization",
    plugin_id="plugin_01Hq3vX8kZcN2mB7pR4tY9wL",
)
```

The plugin returns to its marketplace's default, and group settings are unaffected. This applies to organization-owned plugins and needs an Enterprise Admin API key with `write:plugins`.